**Exit codes 129, 130 and 143 from the Claude Code installer**

Exit codes 129, 130 and 143 in the Claude Code message `Installation was killed before it could finish (exit code <N>)` all mean that something interrupted the install. A closed terminal is one example. The message comes from the install script used on macOS, Linux and WSL, and the fix for these three codes is to run the install command again:

```bash
curl -fsSL https://claude.ai/install.sh | bash
```